**Incident review: an order was cancelled after the user had interrupted the agent**

*What happened.* A support application built on Claude Managed Agents exposed a custom tool, `cancel_order`, which the application itself executes. An `agent.custom_tool_use` event arrived with `evaluated_permission` set to `ask`, meaning the call needed approval. While a staff member was reading the request, an interrupt closed the call. The staff member then approved it, the client sent `user.tool_confirmation`, got a 200 response, and cancelled the order.

*What worked.* The basic gate was correct. The client ran calls marked `allow`, ran `ask` calls only after approval, and neither executed denied calls nor sent a `user.custom_tool_result` for them.

*Cause.* The client took the 200 as proof that the call was still open. A confirmation for a closed call also returns 200. What a closed call never gets is an echo of the `allow` on the event stream. Confirming, running and sending the result in sequence, with no further check, executes a call that an interrupt closed during approval.

*Changes made.*

1. After approving, the client now runs the tool only once the server echoes its `allow` on the stream, which is the behavior a client that real users depend on should have.
2. The server can hold that echo until the turn's earlier calls are dealt with, so the client answers those earlier calls right away and does not block them on the echo.
3. When the client reads history through `events.list()`, a confirmation counts only if it has a `processed_at`.
4. The client skips any call that closed before it ran. Two signs show this: the call has a result that this client did not send, or the call's thread has ended.